An operations engineer is moving a meeting bot onto a Linux server that has no screen and no sound card, and he needs to know how to deal with audio there. The video-sdk/linux skill in the partner-built Zoom plugin (anthropics/knowledge-work-plugins) answers this for the Zoom Video SDK for Linux by using virtual audio on headless machines. The code creates a `ZoomVideoSDKVirtualAudioSpeaker` with `new` and assigns it to the `virtualAudioSpeaker` field of the session context, the `ZoomVideoSDKSessionContext` that holds the join settings. This happens before the join call.

```cpp
ZoomVideoSDKVirtualAudioSpeaker* vSpeaker = new ZoomVideoSDKVirtualAudioSpeaker();
session_context.virtualAudioSpeaker = vSpeaker;

IZoomVideoSDKSession* session = video_sdk_obj->joinSession(session_context);
```

The skill's prerequisites also mention installing `pulseaudio` for machines without a sound card, but they mark the virtual speaker or microphone in code as the recommended option.